**Q: Which tab holds sensor data in the claude-for-manufacturing workbook? I can't find my spindle-load readings.**

No tab holds it, and that is intentional. The consolidated dataset that the plugin's `data-consolidate` skill produces has no sensor tab, and its contract says there should not be one. Tabs in the workbook are entities, and the join hangs off five anchors: part, production work order, sales order, lot and asset. A spindle-load curve at sub-second resolution is not an entity keyed on an anchor, and folding it in "would produce a workbook nobody can open." The dataset is therefore not authoritative for high-frequency sensor traces. The `root-cause-capa` skill reads the raw historian export when it needs one.